**Countdown: last chances before 0.16.x starts on Docker Compose**

Moving self-hosted Claude Managed Agents from 0.20.0 back to 0.16.x closes several windows. This countdown shows what has to be collected before each one shuts.

**While agents still take work.** Find Claude Haiku 4.5 sessions with long histories and finish the tasks that matter. On 0.16.x or earlier, such a session with more than 200,000 tokens of history ends permanently at its next turn.

**While 0.20.0 still serves files.** If agents used the Files API, stop giving them work and let sessions finish. Download the outputs that you need, because the old release can't serve them. After that, clients stop sending the `self-hosted-files-2026-12-09` beta, which the old release can refuse.

**When the outage begins.** A redeploy is planned downtime. Clients stop first, running sessions finish if they can, and workers that you started yourself stop afterward.

**Before the old release starts.** Copy the session files that you need, since sessions can lose them when 0.16.x or earlier starts. Docker Compose is the only platform where those files can be recovered later.

**At the swap.** With the terminal prepared and idle sandboxes given time to save their memory store files, take down the new stack from its own directory:

```bash
docker compose stop sandbox
docker compose down
```

Move to the old Compose directory and bring up the old stack. The command waits for the server to be ready.

```bash
docker compose up --build -d
```